**A colleague insists file uploads to Claude only work with a beta flag. Who's right?**

*I removed `files-api-2025-04-14` from our Java code during cleanup, and he wants it restored because "Files is experimental."*

His information is outdated. The Claude Files API is out of beta, and Java code no longer needs the `files-api-2025-04-14` header. Older code that sends it can be moved to `client.files()` with no beta header. The condition is the SDK version: this requires Java SDK 2.56.0 or later, so check your dependency before merging the cleanup.

There is one behavioral difference to mention to him. Requests that still send the old header get a file's expiry back only when an expiry is set. With `client.files()` and no header, you read it through `expiresAt()` on `FileMetadata`, an `Optional` that is empty when the file has no expiry.